**The stop's reason may never reach an idle event**

Code that waits for a stop's own reason on an idle event can wait in vain in Claude Managed Agents with async tools (a beta). After a non-budget stop with a call waiting on you, that reason isn't sent on any later idle event, a subagent's thread isn't terminated, and your answer or message can let the agent go on. The budget differs: your answer leads to the script continuing or being ended by the server, and `budget_reached` arrives when the last script is gone. Both paths begin at an idle event with `requires_action`.